**Which types do I import for Claude's beta Messages features in Rust? There seem to be two `MessageCreateParams`.**

There are two, and the module path decides which one you get. In the Claude API Rust SDK (the `anthropic` crate), beta Messages features go through `client.beta().messages()`, which takes the types in `anthropic::types::beta::messages`. Most of them are easy to spot by their `Beta` prefix, such as `BetaMessageParam`. `MessageCreateParams` is unprefixed, so it has the same name as the one in `anthropic::types::messages`. For beta calls, import it from the beta module:

```rust
use anthropic::types::beta::messages::{BetaMessageParam, MessageCreateParams};

let params = MessageCreateParams::new("claude-opus-5-6", [BetaMessageParam::user("Hello")], 16000);
let message = client.beta().messages().create(params).await?;
```

A beta feature also needs its header, which you add by calling `add_beta()` on the params with the beta's name.